Keeping five people in the UK and Australia on the same dataset, without version control issues, is the collaboration result that Anthropic's case study reports for Audience Strategies. Team members who produce the "State of Electronic Music" report access shared knowledge bases whose materials are all live-linked from Google Docs. The feature that holds these shared knowledge bases is Claude Projects.